**Q: I'm building a little dashboard of our dreams. How do I identify them, and which time fields can be null?**

Every dream object in the Claude API, the record of a memory-store reorganization job created with the beta `POST /v1/dreams` endpoint (header `anthropic-beta: dreaming-2026-04-21`), has `type: "dream"` and a unique `id` shaped like `drm_...`. It carries three RFC 3339 timestamps. `created_at` is always a string, and lists of dreams are ordered by it with the newest first. `ended_at` records when the dream reached `completed`, `failed`, or `canceled`, and is `null` while it is `pending` or `running`. `archived_at` records when the dream was archived and is `null` if it hasn't been. The Dreams API is in research preview, so these shapes may change.